Four places can hold the difference between one Claude API request and the next: the model, the system prompt, the tool definitions and the message history. When prompt caching stops hitting for no obvious reason, checking each by trial and error is slow. The API can name the diverging part for you by comparing the new request against the one before it. That capability is called cache diagnostics, and it is a stable feature.